SDK spellings of the `wag` credential fields vary in Java, PHP, C# and Go. `mcp_server_url` is `mcpServerUrl` in Java, `mcpServerURL` in PHP, `McpServerUrl` in C# and `MCPServerURL` in Go. `scope` is `Scope` in C# and Go. `aud_tenant` is `audTenant` in Java and PHP, and `AudTenant` in C# and Go. The credential configures workload authorization grants, the Claude Managed Agents feature in by-request beta on the Claude API.